**Q: We had no chance to list agents before restoring our self-hosted Claude Managed Agents database. I paused everything to be safe, but can I now unpause whatever wasn't paused in the backup?**

Not automatically. An agent list read from the restored database lacks every pause made after the backup, so an agent that looked active may have been paused in that window.

The right order is to read `GET /v1/agents?include_archived=true` as an administrator, note the agents with `status.type` of `pausing` or `paused`, and then pause every agent. Check that your blanket pause covered archived agents too.

For an agent that you didn't note, unpause it later only if you're sure that it wasn't paused before the restore.